Retry settings, rate-limit headroom and compaction off the user's path are the Claude API latency levers for stalls. They apply when a few tasks are far slower than the rest and investigation shows that stalling is the reason. Other causes of slow outliers have other levers, with limits and signals for long work and hedged requests for variance, so the cause should be established before any of these is changed.